**`ANTHROPIC_DEFAULT_SONNET_MODEL` and `ANTHROPIC_DEFAULT_OPUS_MODEL`**

`ANTHROPIC_DEFAULT_SONNET_MODEL` and `ANTHROPIC_DEFAULT_OPUS_MODEL` are environment variables that control three model aliases in Claude Code, Anthropic's agentic coding tool: `opusplan`, `opus` and `sonnet`. They were introduced in version 1.0.88. That release also extended the input given to the status line with a new field:

```
exceeds_200k_tokens
```